**Updating `add_user_message()` and `add_assistant_message()` for tools**

`add_user_message()` and `add_assistant_message()` are examples of helper functions that a developer may use to build message history for the Claude API in Python. Versions written for simple text conversations likely support only single text blocks. They need updating when tools (functions that Claude can call) are used, because the content can then have multiple blocks, including tool use blocks that specify a function call. For an assistant reply, the history entry has to keep the full content of the API response:

```python
messages.append({
    "role": "assistant",
    "content": response.content
})
```